Tomás, a logistics analyst, keeps five years of shipping records in one Excel workbook with dozens of sheets. He has already checked Review, Workbook Statistics, hunted hidden shapes in the Selection Pane, and run Check Performance on a saved copy. The file is still too large, and Claude for M365 still struggles when he asks it to compare two quarters.

The next move is to copy only the sheets he needs into a new workbook and work with Claude there. For his comparison, that means the two quarterly sheets and the lookup sheet they depend on. Claude for M365 sends each step to Office and waits for it to finish, so a workbook holding just the relevant sheets gives Office less to handle on every step.